Rashid has just taken over IT at a training institute. His predecessor asked Anthropic to set up, and later adjust, the link between the institute's platform and Claude, but left no notes on when either job was done.

The history is in the Compliance API activity feed, served by `GET /v1/compliance/activities`. Two activity types cover LTI platform integrations: `lti_platform_created` records that Anthropic staff created one on behalf of an organization, and `lti_platform_updated` records that Anthropic staff updated one on behalf of an organization. Both describe work by Anthropic staff rather than a user's launch, which has separate types (`lti_launch_initiated` and `lti_launch_success`).

```
GET /v1/compliance/activities?activity_types[]=lti_platform_created&activity_types[]=lti_platform_updated
```

Ordering the results by the optional `created_at` field gives Rashid the timeline he is missing.